**Q: Pagination on `usage_report`: do I send `page=2`?**

No. On the legacy Claude Enterprise endpoint `GET /v1/organizations/analytics/usage_report`, the `page` query parameter takes a cursor, not a page number. Copy the value of the `next_page` field from a previous response and pass it as `page`:

```
GET /v1/organizations/analytics/usage_report?starting_at=2026-03-01T00:00:00Z&bucket_width=1h&limit=168&page=<next_page value>
```

The cursor is opaque, so pass it along unchanged and don't parse it or build one yourself. You need it whenever the range holds more time buckets than `limit` allows on one page. For example, 31 days of hourly data is 744 buckets, while a page with `bucket_width=1h` holds at most 168.